**Why a suggested plugin moved back down the list**

A Claude Code user saw a plugin at the top of a list, labeled `suggested for terraform commands`, and next time found it in its ordinary position. That's expected. A plugin whose relevance signals match is placed first, with a label identifying the signal (another is `suggested for this directory`), only on the first viewing during a match. The event is recorded in `~/.claude.json`, so the placement doesn't recur on that machine. This one-time behavior is the pin in the `/plugin` Discover tab.